Imagine mounting `data.csv` in a Managed Agents session and later looping over that session's beta file list to download results. The mounted file is in the list too, next to the outputs, so a download loop has to filter entries before fetching them. The Anthropic Java SDK exposes an optional flag for the purpose, and treating an absent flag as false makes the loop skip that entry. The flag is `entry.downloadable()`.

```java
for (var entry : page.autoPager()) { // page from client.beta().files().list(...) scoped to the session
    if (!entry.downloadable().orElse(false)) continue;
    try (var download = client.files().download(entry.id())) {
        Files.copy(download.body(), outDir.resolve(entry.id()), StandardCopyOption.REPLACE_EXISTING);
    }
}
```